A key file on your own compute is a fallback in Claude Science (beta) for a service that has no connector, provided you accept the risk. Claude asks first and then explains how to save the API key. Keeping a key in a file isn't recommended: any code able to read the file, a malicious package included, could send the key to any site it can reach. Choose a key with limited access that you can revoke, and never paste it into the chat.